A Code with Claude session about caching, harnesses and advisors, framed around building on Claude at GitHub scale, had two speakers: Mario Rodriguez, CPO of GitHub, and Brad Abrams of Anthropic. Together they broke down how GitHub's Copilot team, which ships Claude to millions of developers, pushes quality up and costs down while operating at scale.